Employees at Rakuten can assign a task to an enterprise agent that plugs into Slack and Teams and receive a deliverable in return, such as a spreadsheet, slides or an app. These specialist agents span product, sales, marketing and finance, and deploying each one took no more than a week. Anthropic's customer case study says Rakuten shipped them when Anthropic released Claude Managed Agents.